**Building a mapping table for Compliance API authentication events: which types fan out to linked orgs, and to whom?**

The Activity Feed copies six authentication types from the parent organization, in two groups. Successful sign-ins (`sso_login_succeeded`, `magic_link_login_succeeded`, `social_login_succeeded`) and sign-outs (`user_logged_out`) are copied to the member's linked organizations. Failed sign-ins (`sso_login_failed` and `magic_link_login_failed`) go to the organizations of whichever member has the email address used in the attempt. No other sign-in types are copied. A key restricted to one organization reads these copies, while a parent-organization key never returns them. Activities from before December 2026 were not copied, so your table applies only from then on.